At a manufacturing company that pays Anthropic by invoice, a developer-tools lead named Sofia has approval to explore contributing her developers' coding sessions toward improving Claude. She doesn't know whether the company qualifies or whom to ask.

What she is after is the Development Partner Program, an optional program in which eligible organizations voluntarily share their Claude Code sessions with Anthropic to improve its services, including model training. For organizations on invoice billing, the way to find out about eligibility is to contact their Anthropic account executive, so Sofia's next step is a message to that person.

Two points are worth knowing beforehand. Accounts on Anthropic's zero data retention agreement are not eligible. The setting also applies to all members of the organization, who are informed when it enrolls.